**Update a Telemetry Destination: curl pattern for Claude Platform on AWS**

Update a Telemetry Destination changes a destination's settings, state or workspace coverage. On Claude Platform on AWS, the curl pattern combines a regional host, SigV4 signing, a session token header and a workspace ID header:

```bash
curl https://aws-external-anthropic.$AWS_REGION.api.aws/v1/organizations/telemetry_destinations/$DESTINATION_ID \
    -H 'Content-Type: application/json' \
    -H 'anthropic-version: 2026-10-21' \
    --aws-sigv4 "aws:amz:$AWS_REGION:aws-external-anthropic" \
    --user "$AWS_ACCESS_KEY_ID:$AWS_SECRET_ACCESS_KEY" \
    -H "x-amz-security-token: $AWS_SESSION_TOKEN" \
    -H "anthropic-workspace-id: $ANTHROPIC_AWS_WORKSPACE_ID" \
    -d '{}'
```

The `{}` body is only a placeholder. The endpoint requires at least one field, such as `display_name` or `state`.